**Is there a way to hook Claude Code up to Discord?**

Yes. The Claude plugin marketplace lists a plugin called Discord, and it provides a Discord channel for Claude Code. Its listing describes it as a "messaging bridge with built-in access control." Those words cover two things. The plugin serves as the messaging link between Discord and Claude Code, and control over access to that link comes as part of the plugin itself. Anyone looking for it in the marketplace will find it under the plain name Discord.